**Finding a credential's new ID after its secret was replaced**

An `id` saved from an older Claude Tag event may not be the Bundle credential's `id` any longer if its secret was replaced outside the Claude Tag API. Search the Activity Feed for an event with the saved value in `previous_credential_id`, then read the `id` after the change from `credential_id`. The event type that carries both fields is `ccr_agent_proxy_credential_rotated`.